**Which account a security run counts toward**

The account that owns a GitHub Actions job's credential is the one that a pull request review counts toward. Triaging an existing findings list or analyzing a repository's attack surface works differently, since every such run is added to the usage of the person using the feature. Anthropic set out this split for the Claude Security plugin for Claude Code when it announced the three features in beta on Nov 24, 2026.